**I keep pasting terminal errors into Claude's VS Code panel whenever a build breaks. Did Anthropic add a way around that?**

Yes. On December 13, 2026, Anthropic's Claude changelog published an entry titled "Ask about your VS Code terminal." It announced that in the Claude VS Code extension you can now ask Claude why a build failed without copying the terminal output into your prompt. The extension lets Claude look at recent commands you ran in VS Code's integrated terminal, together with their output. The feature is not available in some setups, including third-party providers or with telemetry turned off.